**Q: On Claude Mythos Preview, do I have to opt in to thinking, and is there a way to give it a token budget?**

No opt-in is needed. Claude Mythos Preview always thinks, and when a Claude API request has no `thinking` parameter, the model uses adaptive mode by default.

A budget belongs to the other mode, extended thinking. To request it, set the thinking type to `"enabled"` and include `budget_tokens` in the same `thinking` object. So omitting `thinking` gets you adaptive mode, and `"enabled"` plus `budget_tokens` gets you extended thinking. What you can't send is `{"type": "disabled"}`, which this model rejects with a 400 `invalid_request_error`. The fix for that error is to leave `thinking` out and lower effort.